**Where prompt caching helps most**

Prompt caching lets a Claude API request store context and reuse it on later calls. The Claude Cookbook prompt caching tutorial (August 14, 2024) named three situations where it is especially valuable. The first is a large document or codebase that stays constant across multiple queries. The second is a system prompt containing detailed instructions. The third is a multi-turn conversation. Caching is enabled by adding `"cache_control": {"type": "ephemeral"}` to a content block, and the gain appears once a later call reads what the first call stored.